Picture a request that changes three limits on a Claude workspace's model group, with a typo in the third limiter type. Nothing changes, not even the first two limits, because the Rate Limits API checks the entire body up front and returns 400. Now picture all three entries being valid but the third failing while it is applied. The call still returns an error, yet the first two changes stay applied, since entries go in one by one after validation. Both outcomes describe the Set Workspace Rate Limits endpoint, which isn't available on Claude Platform on AWS.